Claude Code's agentic loop, the cycle of gathering context, taking action and verifying results, changes shape depending on the request. A question about a codebase might need nothing beyond context gathering. Fixing a bug cycles through all three phases repeatedly, and a refactor might involve extensive verification. At each step Claude decides what is required from what the previous step revealed, chaining dozens of actions together and correcting course along the way.